**Shouldn't I run every Claude model at every effort level, just to be thorough?**

A full grid pays for runs that cannot win. In a cost search, once a configuration passes your quality floor, it becomes the incumbent, and anything priced above it cannot beat it regardless of score. So you probe only configurations projected to cost less. A measured migration on a frontier-hard eval shows the difference. The actual program spent real money running the mid tier at high effort and learned that it was priced above the incumbent. A replay with pruning by incumbent cost skips that run entirely. Pruned configurations are deferred, so re-admit one if your cost projections recalibrate.